Daffy MCP, a plugin in the Claude marketplace, answers questions about where a member's fund stands at Daffy, a donor-advised fund that holds a person's giving in one account. Under the heading "Know where you stand", its listing names four things a user can ask Claude for: the balance, how much they can give right now, how the fund is invested, and how it has performed.